The `ToolSearchToolRegex20251119` class is what a `new ToolUnion(...)` wraps to declare tool search, a non-beta feature, in the Claude API C# SDK. It comes with a pitfall: `Type` must be set explicitly in the object initializer. The required value is `ToolSearchToolRegex20251119Type.ToolSearchToolRegex20251119`, and the request carrying the tool is sent with `client.Messages.*`.

```csharp
new ToolUnion(new ToolSearchToolRegex20251119
{
    Type = ToolSearchToolRegex20251119Type.ToolSearchToolRegex20251119
})
```